`setup-zoom-webhooks`, invoked as `/setup-zoom-webhooks`, is a skill in the partner-built Zoom plugin kept in Anthropic's GitHub repository anthropics/knowledge-work-plugins. Its description calls it a reference skill for Zoom webhooks. It is meant to be used after a request has been routed to an event-driven workflow, and it covers five kinds of implementation work: subscriptions, signature verification, delivery handling, retries and event-type selection. The Zoom plugin as a whole is a Claude plugin for planning, building and debugging Zoom integrations.